An IT administrator at a media company uses Claude on Google Cloud, in the Anthropic managed setup. He has the ID of a record of messages that Anthropic flagged for his organization to review, and he wants to read it from a terminal with his `gcloud` credentials.

That record is a compliance review case, and the beta Get Review Case endpoint reads it. On Google Cloud (Anthropic managed), the URL is on `claude.googleapis.com` and includes the project, while the bearer token comes from `gcloud auth application-default print-access-token`:

```bash
curl https://claude.googleapis.com/v1/projects/$ANTHROPIC_GOOGLE_CLOUD_PROJECT/locations/global/claudeOrganization/invoke/v1/compliance/review/cases/$CASE_ID \
    -H 'anthropic-version: 2026-10-21' \
    -H "Authorization: Bearer $(gcloud auth application-default print-access-token)"
```

He fills `ANTHROPIC_GOOGLE_CLOUD_PROJECT` with his project and `CASE_ID` with the case ID, which has the form `rvc_...`. The location segment of the URL is `global`. A review case lists the flagged messages by ID and doesn't include their content.